Anthropic's `<frontend_aesthetics>` prompt, published November 12, 2025, moves from the general to the specific. It starts with context on the problem being solved and then gives targeted advice for each design dimension: typography, color and theme, motion, and backgrounds. Anthropic's authors said they had found this type of high-level context to be a helpful prompting tactic for calibrating outputs. The prompt's first sentence states the problem:

```
You tend to converge toward generic, "on distribution" outputs.
```